**Clearing `Agent descriptions are over the 15.0k-token limit` in Claude Code**

This warning reports that the names and `description` frontmatter of your subagents, built-in ones excluded, total more than an estimated 15,000 tokens. There are two ways to bring the total down:

* Shorten the `description` frontmatter in your agent files, such as those in `.claude/agents/`. You can edit them yourself or ask Claude to trim them.
* Remove agent files that you no longer use.

Every agent still loads while the warning is showing.